Claude-Agent traffic comes from Anthropic-hosted browsers that some Claude products, including Claude Duet, use to complete tasks at a user's direction. A website owner's choice to allow or disallow it has a direct effect on the site's own users. It controls whether they can ask Claude services that rely on this type of agentic browser use to complete tasks on that website.